**Planning scenario: a PHP storefront team and a Ruby support team**

A retailer has two teams adopting Claude Models on Google Cloud (Anthropic managed). The storefront team writes PHP and the support-tools team writes Ruby. The engineering lead wants neither team to be able to change the other's batches and files.

Her first sketch uses one Google Cloud project with a workspace for each team. Creating them would be easy: the Claude Console page **Settings > Workspaces** adds workspaces, shows their IDs, and renames or archives any of them except the Default Workspace. The sketch fails on access, though. An IAM role is granted on the project and reaches every workspace inside it, so a storefront developer with `roles/claude.user` could act in the support workspace as well.

The revised plan gives each team its own project. An Anthropic organization is tied to a single project, so setup runs again in the second project, from step 2 (enabling the services) onward.

For local development, each developer who has permission to change their project's IAM policy grants the role to their own Google account, swapping in the team's project ID and their email address:

```bash
gcloud projects add-iam-policy-binding my-project-id \
  --member="user:you@example.com" \
  --role="roles/claude.user"
```

Each team then installs the Anthropic SDK together with a Google auth package. The storefront team uses the beta PHP client `Anthropic\GoogleCloud\Client`:

```bash
composer require anthropic-ai/sdk google/auth
```

The support-tools team uses the beta Ruby client `Anthropic::GoogleCloudClient`:

```bash
gem install anthropic googleauth
```